**Q: I've done model migrations before and they usually mean weeks of prompt rewrites. Did Elation Health have to rebuild its pipeline for Claude?**

According to its CEO, it did not. Kyna Fong of Elation Health, the primary care electronic health record company, said Claude's long-context and instruction-following performance "was strong enough that we didn't need to re-engineer our pipeline or extensively rewrite prompts." She also made a claim about accuracy and speed: "Claude delivers higher accuracy on chart-based evaluation tasks while operating at a fraction of the latency." Both remarks appear in Anthropic's customer story about migrating Clinical Insights, Elation's chart summary feature, from another model provider to Claude. Claude Haiku 4.5 is the model that now powers the feature.